**The bundled `claude.exe` and CLI preference order on Windows**

The Windows x64 wheel of `claude-agent-sdk`, the Python Claude Agent SDK package, bundles a `claude.exe`. When the SDK discovers the Claude Code CLI on Windows, it follows this order:

1. The bundled CLI.
2. Any native `claude.exe` it can discover.
3. A batch shim, as the fallback.

A real executable usually turns up in the first two steps, so most Windows installs never reach the `Refusing to execute batch script` error. Discovery is skipped while `cli_path` is set.